**Q: Under what circumstances will an MCP server end my event subscription, and do I need a different error parser for each delivery mode?**

The MCP Events extension (SEP-3415, created 2026-10-05) has a server end a subscription when the principal's access is revoked, or when the event type is removed or changed incompatibly. The principal is the same authorized MCP identity that tools use.

One parser is enough for the error itself. The extension has three delivery modes (poll, push and webhook), and the termination signal carries the same nested `error` shape in each. For revoked access it looks like this:

```json
{"code":-32024,"message":"Forbidden","data":{"reason":"Access revoked"}}
```

What differs by mode is the transport that carries this object to the client.